**Q: We lean on precedent deals a lot in pitchbooks. How does S&P Global's tear-sheet skill look for them, and what happens when it comes up empty?**

A: Precedents appear in the Comparable Sector Transactions table of the IB/M&A tear sheet, data permitting. Its columns are Date, Target, Acquirer, EV ($M), EV/Rev and EV/EBITDA, where EV is enterprise value. The skill's Investment Banking / M&A reference calls for searching on the company's specific industry, for example "cloud infrastructure software M&A" rather than "technology M&A". If you specified comps (comparable companies), it also looks for transactions involving those companies. When the tools lack the data, the sheet says "Comparable transaction data not available from data source." Fabricating precedent multiples to fill the table is forbidden.